The archived state of a scheduled deployment (a cron-triggered agent job) in Claude Managed Agents (beta header `managed-agents-2026-04-01`) is terminal: the schedule stops and the deployment accepts no more modifications. Three routes lead there. The first is a direct call, shown here in the Python SDK. The second is archiving the deployment's agent, which archives the deployment within that same operation. The third is deleting the agent, in which case the next scheduled trigger detects that the agent is missing and archives the deployment at that point.

```python
client.beta.deployments.archive(deployment.id)
```